**Q: I was going to open Section 4, Study Design, with a short overview paragraph right under the heading. That's what the NIH/FDA template in the anthropics/healthcare clinical-trial-protocol skill expects, isn't it?**

No. The template's instruction under that heading reads: "No text is to be entered in this section; rather it should be included under the relevant subheadings below." Content for Section 4 belongs under subheadings such as 4.1 Overall Design, 4.2 Scientific Rationale for Study Design and 4.3 Justification for Dose. A description of the trial design, for instance, goes in 4.1. The italic instruction itself is explanatory text, which the template's preface says should be deleted from the finished protocol.